Symlinks and hard links are not reverted when Claude Code restores files. Even if such a path is tracked, both **Restore code** and **Restore code and conversation** in the `/rewind` menu pass over it, leaving its contents as they currently are. Reversing the session's changes there takes a manual edit or a request to Claude to undo them. Claude Code reports the omission with this warning:

```
Restored the code, but skipped N files
```